**Q: My Zoom OAuth callback checks that `state` matches the session. That's all I need to do with it, right?**

Not quite. The OAuth skill in the Zoom plugin, a partner-built Claude plugin in Anthropic's knowledge-work-plugins GitHub repository, lists reusing `state` as a common mistake. The `state` parameter is the random value that guards an OAuth flow against Cross-Site Request Forgery (CSRF). If you compare it and then leave it in the session, it can be reused.

```javascript
// Wrong: state stays in the session
if (state === req.session.oauthState) {
  // State remains in session - can be reused!
}
```

Make it one-time use by deleting it as soon as it matches:

```javascript
if (state === req.session.oauthState) {
  delete req.session.oauthState; // One-time use
}
```